**The signature on a Claude Code session token checks out. Doesn't that already mean it came from my company's environment?**

A good signature isn't enough for that. The check that scopes a token to your Claude Code self-hosted environment (public beta on Team and Enterprise plans) is the audience. The `aud` claim is an array, and your service must reject the token unless that array contains your environment ID. This is how tokens issued to other organizations' environments get turned away.

Your environment ID has the form `ccpool_...`. Find it in the environment's detail dialog on the **Cloud environments** admin page (claude.ai/admin-settings/cloud-environments), or read the `ccr:pool_id` claim from any of that environment's session tokens.